**Urgent messages: background or interrupt (TypeScript Agent SDK)**

Running shell commands, subagents and MCP tool calls can be sent to the background so that Claude reads an urgent message within the current turn. Claude Code supports this from v2.1.286 and adds WebFetch and WebSearch calls in v2.1.287. The `SDKUserMessage` must combine three fields: `priority: 'now'`, a `uuid`, and `origin: { kind: "human" }`. Where that backgrounding doesn't apply, the turn is interrupted and the message is read next. A `'now'` message lacking the human origin, like the one below, gets that interrupting behavior.

```typescript
const interrupting: SDKUserMessage = {
  type: "user",
  message: { role: "user", content: "Stop and list the changed files" },
  parent_tool_use_id: null,
  priority: "now",
};
```